Before letting an assistant into the team chat, Lucas, who leads a three-person robotics hobby group, asks what it can actually do there and how members will know that it's busy.

The Discord plugin for Claude Code exposes five tools to the assistant:

- `reply` sends to a channel.
- `react` adds an emoji reaction to a message.
- `edit_message` edits a message that the bot sent earlier.
- `fetch_messages` pulls recent history from a channel.
- `download_attachment` downloads the attachments of a specific message.

As for the busy signal, inbound messages trigger Discord's typing indicator automatically. While the assistant works on a response, Discord shows "botname is typing…", so Lucas's group can see that a message is being handled.